The AI Video Enhancer Studio plugin runs locally, according to its listing in the Claude marketplace, which states: "Runs locally on your files." The machine that the listing describes is the user's Windows PC, and the video work takes place on an NVIDIA RTX GPU. The files in question are the user's own videos, which an AI agent can have upscaled, stabilized, denoised or converted to another frame rate.